# From scores to a written hypothesis

Each round of eval hill-climbing on a Claude-powered app needs a proposed change, and the path to one runs through two kinds of evidence. `results.jsonl` is a cross-section: for each case, its score on every metric. `trajectory/scores.tsv` is a history: how each case has moved across all earlier rounds. An analyzer subagent receives the train rows of both, never the held-out rows, plus the previous round's train-split traces (the transcript files).

The scores serve as a map. The analyzer scans them to decide which transcripts deserve reading, and the method is left to it. Sorting by the target metric surfaces the weakest cases. Diffing low scorers against high scorers shows what separates them. Correlating across metrics reveals scores that move together, and the history exposes cases stuck flat round after round.

What comes back is a proposed change and a short rationale citing the specific traces that motivate it. That rationale is saved as `vN/change.md`. The file can also originate without any analyzer: when the user has named a specific fix, or the last round's result points straight at one, it is written directly.

The reading happens in a subagent for two reasons. One fresh analyzer is spawned per round through the Claude Code Task tool, so transcript text never accumulates in the outer session that drives the loop. And since that outer session opens no transcripts and works from scores alone when choosing changes, the only component that proposes changes from transcripts has seen train data exclusively. Held-out test content has no route into the change.